A numbered list of proposed changes, with nothing applied to any account, is the result of one command in the Windsor.ai for Paid Media plugin for Claude. The review behind that list is read-only and takes in every connected ad account. Because it never applies anything, the plugin's listing says it can safely run as a scheduled task. The command is `/optimization-review`.